**How long Claude Code keeps local session data**

Thirty days is the default period for which Claude Code retains session transcripts and other application files stored locally. Changing that period means setting `cleanupPeriodDays` to a different number of days. For one week of retention across a Claude Enterprise organization, an Owner or Primary Owner adds the key with the value `7` to server-managed settings in the admin console, or IT includes it in the `managed-settings.json` file deployed to developer machines.

```json
{ "cleanupPeriodDays": 7 }
```